Four things can break a startup that has already found real traction: technical debt coming due, a founder who turns into the bottleneck, security and compliance work that can no longer be put off, and expansion before the company is ready. Anthropic lists these as the Launch stage failure modes in "The Founder's Playbook: Building an AI-Native Startup." The same guide ranks finding product-market fit as the early lifecycle's hardest problem and treats holding on to that fit as the Launch stage challenge.